**Can I blanket-replace `MessageParam::Content` with one new constant in Ruby?**

*Hoping for a single sed command here.*

One substitution won't cover it, because the replacement depends on the role and on whether the type is beta. The Claude Ruby SDK v2 (API version `2026-10-21`) removed both `Content` constants:

- `MessageParam::Content` becomes `Anthropic::MessageContentParam`, or `Anthropic::SystemMessageParam::Content` when the message is a system message.
- `BetaMessageParam::Content` becomes `Anthropic::Beta::BetaMessageContentParam`, or `Anthropic::Beta::BetaSystemMessageParam::Content` for a beta system message.

Check each use to see whether it handles system content before choosing a name. Keep your pattern away from the `Role` enum modules, which remain in v2.